`client.beta.user_profiles` is the beta namespace for Claude Platform user profiles (end customer records) in Anthropic's Python SDK. Some releases of it add a user profiles beta to the `anthropic-beta` header by themselves, and responses then omit `enforcement_status` and `enforcement_actions`, which report restrictions and bans. The other SDKs and the CLI have matching namespaces. Call the non-beta one:

| Language | Beta | Non-beta |
| --- | --- | --- |
| Python | `client.beta.user_profiles` | `client.user_profiles` |
| TypeScript | `client.beta.userProfiles` | `client.userProfiles` |
| C#, Go | `client.Beta.UserProfiles` | `client.UserProfiles` |
| Java | `client.beta().userProfiles()` | `client.userProfiles()` |
| PHP | `$client->beta->userProfiles` | `$client->userProfiles` |
| Rust | `client.beta().user_profiles()` | `client.user_profiles()` |
| CLI | `ant beta:user-profiles` | `ant user-profiles` |